**Q: My Python helper grabs `response.content[0]` to show Claude's reply. What has to change before I adopt the `mcp-client-2026-09-15` beta?**

That beta of the MCP connector pins a remote MCP server's tool list across turns, and under it assistant messages contain `mcp_tool_listing` blocks. Code that reads `content[0]` must skip them. Skip them only when reading, though, because later requests need each assistant message back unchanged, with those blocks included.

```python
visible = [b for b in response.content if b.type != "mcp_tool_listing"]
messages.append({"role": "assistant", "content": response.content})
```

Read from `visible` and store the full `response.content` in the history. Send the beta on every request through `client.beta.messages.create(...)`. It is offered on the Claude API and Claude Models on Google Cloud (Anthropic managed).